To keep things simple, the developer of a household budgeting app saves every pending login in one table keyed by its random token. When a callback arrives, he finds the row using the token in the URL. Any valid link then matches a row, whichever browser opens it.

That shortcut is unsafe in Sign in with Claude, which is a Beta Service. The token is `state`, a random value the back end creates before redirecting to `auth.claude.com` and stores with the user's browser session. Finding the stored value by the callback's `state` lets a forwarded link sign the user in as someone else. The expected value must come from this browser's own session. In Python, with `stored` loaded from that session and `params` holding the callback's query parameters:

```python
import secrets

if not secrets.compare_digest(
    params.get("state", "").encode(), stored["state"].encode()
):
    raise ValueError("state does not match")  # redirect to your error page
```